**Keyword search and semantic search in the Evernote plugin, compared**

The Evernote plugin in the Claude marketplace is built on the Evernote MCP server, which its listing describes as connecting an Evernote account to AI tools so that they can search years of captured notes, documents and files. The server offers two ways to search, and they suit different situations.

| | Keyword search | Semantic search |
|---|---|---|
| Matches on | Keywords | Meaning, or what a note is about |
| Method | Evernote's search grammar, which filters by notebook, tag and date | Surfaces notes by their subject |
| Useful when | The words, notebook, tag or date are known | The user can't remember the words they used |

Someone who knows that a note carries a certain tag and sits in a certain notebook can narrow the results with the search grammar. Someone who recalls only the topic of a note can search semantically instead.

The listing names six search tools. Five are named for the kind of object they look for: `search_notes`, `search_notebooks`, `search_spaces`, `search_tags` and `search_tasks`. The sixth is `semantic_search`.

What can be found goes beyond typed text. Under the heading "Find what you never typed," the listing says that search reaches text inside scanned documents, photos and images, and inside transcribed audio and video. As a result, handwritten pages, whiteboard shots, receipts and recorded meetings are all searchable alongside written notes.